**Carrying "monitoring" items from one on-call shift to the next**

An on-call handoff labels each item resolved, monitoring or still open. Items labeled "monitoring" risk being dropped when the next week's handoff is written. To have Claude Cowork carry them forward, give it the previous version for context: place last rotation's handoff brief in the working folder, the folder you point Cowork at for the task.